A Console Admin API key cannot carry the scopes that the Compliance API's content and directory endpoints require. Any such call returns a 403 that names the scope needed. Listing chats with this key, for instance, produces:

```json
{
  "error": {
    "type": "permission_error",
    "message": "Missing required scopes. Got: ['api:admin', 'read:compliance_activities'] Needed one of: ['read:compliance_user_data', 'read:org_audit']"
  }
}
```

Access to these endpoints comes from a Compliance Access Key created in claude.ai with the scope that the endpoint family requires.